`end_turn` is a `stop_reason` on the `session.status_idle` event in Claude Managed Agents (beta), and it signals completed workflow work only under conditions. A workflow run is one execution of a program that the agent wrote to run many agents. Every run announced by `workflow_run.created` must already have sent `workflow_run.status_ended`, and the `end_turn` idle must arrive after that. The idle also can't be the result of your own request, such as an interrupt. Once you have interrupted, ignore idles until you have sent your next `user.message` or `user.define_outcome`.